**How the typography-only prompt ends**

The typography-only prompt in the Claude Cookbook guide "Prompting for frontend aesthetics" (October 21, 2025) is appended to a system prompt to guide Claude's font choices. Its final line describes the intended result: the design uses one distinctive font decisively, the font loads from Google Fonts, and the choice is stated before the code begins.

```text
Pick one distinctive font, use it decisively. Load from Google Fonts. State your choice before coding.
```